On a Windows device where Claude Desktop came from the standard installer, an Anthropic-signed executable sits under each user's profile, outside the app package, because the app downloaded it there. This process is active during Code sessions, Chat conversations and tasks in Cowork (the app's agentic workspace), and it opens connections to the Claude for Government host. It is Claude Desktop's agent helper, named `claude.exe`.